**`BaseHookInput`**

`BaseHookInput` is the base that all hook input types in the TypeScript Agent SDK extend. Three string fields are always present: `session_id`, `transcript_path` and `cwd`. Seven are optional: `prompt_id`, `permission_mode`, `effort`, `model`, `context_window`, `agent_id` and `agent_type`. Two of the optional fields are objects, since `effort` wraps a `level` string and `context_window` wraps a `context_window_size` number.

```typescript
type BaseHookInput = {
  session_id: string;
  transcript_path: string;
  cwd: string;
  prompt_id?: string;
  permission_mode?: string;
  effort?: { level: string };
  model?: string;
  context_window?: { context_window_size: number };
  agent_id?: string;
  agent_type?: string;
};
```